Five minutes is the most that the server allows for one agent turn, and a turn may well take minutes, since bash commands and web searches happen in the agent's workspace as the answer streams over SSE. Hosting follows from that: serverless functions need a higher max duration, and hosts that buffer responses or cut requests off after a few seconds suit only the frontend. These platform notes apply to the runtime of the Claude Managed Agents × CopilotKit finance assistant quickstart.